**Q: If Claude summarizes the early part of my long chat, is everything we discussed at the start gone for good?**

No. Automatic summarization applies to users on paid Claude plans with code execution enabled, and it happens when a conversation approaches its context limits. Claude condenses the earlier messages at that point, but your full chat history is preserved, and Claude can still reference it after the summarization. The benefit of the feature is that most of these users rarely see a length limit error, the one that begins "Your message will exceed the length limit for this chat," during normal use.